**Changing devices partway through a task**

A task doesn't have to finish on the device where it began. You can change surfaces while Claude is still working, because the session belongs to your Claude account instead of one machine. This applies when you use Claude Cowork in the cloud, where the work runs on Anthropic's servers. Web and mobile access is on Pro, Max, Ultra, and Team plans (beta on Team), and on Enterprise when an owner enables it.